Viewing and editing happen in different places when scientific figures are searched for or generated from Claude with BioRender. Results and previews are seen right in the conversation, while further editing takes place in BioRender, reached through the link that every item includes. This arrangement is how the Claude marketplace listing describes the BioRender connector.